**Q: We're running several analyses of the same endpoint and I'm worried about false positives. What does the FDA protocol template in the anthropics/healthcare clinical-trial-protocol skill want us to write? And do we have to repeat the methods for every endpoint?**

A: Section 9.4.3 addresses both points. When there is more than one primary endpoint, or more than one analysis of a particular endpoint, the protocol should state the statistical adjustment used for the Type I error criteria. If you made no adjustment, give reasons why it was considered unnecessary. As for repetition, the template notes that when there is more than one endpoint, those with the same analytic issues can have their statistical approach described as a group.